A sales team lead was told by an automated summary that her role had no access to a Claude connector, although her team used it that morning. The summary's script treated every value other than `allow`, `ask` or `custom` as a denial, and the actual value was `unknown`. In List Connector RBAC Roles (`GET /v1/organizations/connectors/{connector_id}/rbac_roles`), a `permission` of `unknown` means the endpoint did not determine that role's access. Either the role holds more permissions than the endpoint reads, or the role was no longer found when its permissions were read. It must not be taken as `blocked`, the value for a role that does not grant the connector. This beta Connectors API call needs `anthropic-beta: ce-connectors-2026-09-16` and is for Claude Enterprise organizations, excluding Claude Console and HIPAA-readiness-enabled ones.